**HTTPS requirement for Claude apps gateway**

Claude apps gateway must be reachable over `https://` from developer laptops and from any browser used for sign-in, because it serves the device-verification page on the same listener. There are two ways to provide TLS: supply a certificate through `listen.tls` in `gateway.yaml`, or run behind a TLS-terminating ingress. Either way, set `listen.public_url` to the external origin. At `/login`, Claude Code accepts a plain `http://` origin only when the gateway host is loopback: `localhost`, `127.0.0.1` or `::1`.